**I want to block one particular agent in Claude Code, and separately limit the built-in tools during an interactive session. What are the controls for that?**

Claude Code 2.1.0, released January 7, 2026, added a control for each. To disable a specific agent, use this syntax, with the agent's name in place of `AgentName`:

```
Task(AgentName)
```

It was supported in two places: the permissions in settings.json, and the `--disallowedTools` CLI flag. For your second goal, the release added support for the `--tools` flag in interactive mode, which restricts the built-in tools that Claude can use during interactive sessions. Keep the two apart: `Task(AgentName)` targets one named agent, and `--tools` narrows the set of built-in tools.